**Scoping a multi-organization key to a few projects**

With a Compliance Access Key that reads several Claude Enterprise organizations, fetching only certain projects' remote sessions starts by pinning the request to one organization: put the project's `organization_uuid` alone in `organization_ids[]`. Get the IDs from List projects, keeping those whose `is_coordinated` is `true` (the new projects experience). Send at least 1 and at most 10, holding no more than 5,000 sessions combined, and leave `user_ids[]` off, or the Claude Compliance API answers 400. On `GET /v1/compliance/apps/sessions/remote`, the parameter that takes those IDs is `project_ids[]`.